Data handling for async tools in Claude Managed Agents, the beta feature that lets an agent continue while its tool calls run, follows from how sessions are stored. A session is a stateful resource, and its transcript persists until you delete it. The feature is not eligible for zero data retention (ZDR), with a single exception: self-hosted Managed Agents under Legacy ZDR.